The operations bot for a multiplayer game pulls server logs whenever players report crashes. Each log is huge, mostly routine lines, and all of it lands in the model's context.

Programmatic tool calling on the Claude API lets the trimming happen first. Claude writes code that calls your tools from a code execution container, which requires tool version `code_execution_20260120` or later, and that code can filter data before it reaches the context window. Here is Python that Claude could run against a custom `fetch_logs` tool:

```python
server_id = "srv-01"
log_text = await fetch_logs({"server_id": server_id})
errors = [line for line in log_text.splitlines() if "ERROR" in line]
print(f"Found {len(errors)} errors")
for error in errors[-10:]:
    print(error)
```

Only lines containing "ERROR" survive, and the output is reduced further to a count plus the 10 most recent entries in that list.